**Reviewing the tunnel compose file line by line**

A reviewer reading the reference Docker Compose file for Claude Platform MCP tunnels, a research preview, finds the same restrictions on `setup`, `cloudflared` and `mcp-proxy`. Processes run without root through `user: "65532:65532"`. The filesystem is read-only through `read_only: true`. All Linux capabilities are removed with `ALL` under `cap_drop`, and escalation is turned off with `no-new-privileges:true` under `security_opt`. Each image reference includes a digest. Whether these settings satisfy the organization's own security requirements is left to the deployer, who must adjust the reference approach as needed.